Tomás maintains a language-learning app, and a generation job failed overnight. He wants his coding agent to look at what went wrong, check whether his input was too large for the model, and tell him what that model costs.

The Runway Dev MCP, part of the Runway Dev plugin in the Claude marketplace, connects to his Runway Dev account and gives a coding agent four kinds of access. The agent can:

- inspect the models that the project can use, including their input limits and prices;
- manage Model Router configurations and live-avatar resources;
- inspect recorded task-routing decisions;
- read available task error details.

For Tomás, the first item answers the questions about input size and price, and the last one addresses the failure, as far as error details are available for that task. The recorded routing decisions show how the task was routed. All of this requires a Runway Dev account.